**Q: I scheduled a task in Claude Desktop for overnight and closed my laptop. We're on the third-party setup. Won't it just run in the cloud while I sleep?**

No, it won't run in the cloud. In Claude Desktop on third-party (3P), sessions are local, and the only exception is Code sessions over SSH. Your device has to be awake to run long processes and scheduled tasks. The overnight task isn't lost, though: a scheduled task that gets missed because the device was asleep runs when the device wakes up. If you need the result at the scheduled hour, keep the laptop awake through that time.